`Artifacts need a claude.ai login` is a Claude Code error message in the authentication category. It states a requirement of the Artifacts feature: using Artifacts in Claude Code takes a claude.ai login. A user who sees this text should treat it as a sign-in problem and look at how Claude Code is logged in.